One identity provider application serves both terminal and browser logins on a self-hosted Claude Managed Agents server. To extend it to the browser, an administrator adds the server's HTTPS address as its second redirect URI and keeps the final slash, for example `https://cma.example.com/`. This only makes sense after single sign-on is configured, including the part that lets developers log in from a terminal, because the server's console reuses that terminal-login application.